Picture a trip-planning assistant whose third streamed turn fails after two turns of successful tool calls. Starting over would execute those tools a second time, and looping over the same runner is impossible because a consumed runner allows no further iteration. In the Claude TypeScript SDK's beta tool runner, the history up to turn two survives, without the failed third turn, in `runner.params`. Declaring the variable with `let` permits the swap.

```typescript
let runner = client.beta.messages.toolRunner({
  model: "claude-opus-5-6",
  max_tokens: 64000,
  tools: [getWeather],
  messages: [{ role: "user", content: "What's the weather in Paris and London?" }],
  stream: true,
});

// after a mid-stream failure
runner = client.beta.messages.toolRunner({ ...runner.params });
```